**We build on Claude through the Claude Console. I figured any organization with an admin key could use the Connectors API. Is that right?**

That's not the case. The Connectors API, which includes endpoints such as Get Connector Request (`GET /v1/organizations/connector_requests/{directory_connector_id}`), is in beta and is offered to Claude Enterprise organizations only. A Claude Platform organization, the kind managed in the Claude Console, doesn't have access to it.

One more exclusion applies: organizations with HIPAA readiness enabled can't use the Connectors API either. To call it, then, you need a Claude Enterprise organization that does not have HIPAA readiness turned on.